**How do I get Claude Cowork to make a new competitor deck look and read like the one we used last quarter?**

Drop last quarter's comparison deck into your working folder, the folder on your machine that Claude has access to through the Claude desktop app. Claude uses the earlier deck as a template and matches its slide structure and tone in the new one. For example, a file called `comparison-Q1.pptx` can sit beside the competitor's pricing page PDF, their datasheet and your positioning doc. If the last deck lives in Google Drive, adding the Google Drive connector also gives Claude that deck so the new one matches.